The Windows fleet checklist for Claude for Government is written for IT administrators and desktop engineering teams who are preparing Windows devices for Claude Desktop. They use it to confirm what their devices and policies need before pushing the app to the fleet. Several of its items deal with a virtual machine that Claude Desktop runs on each device. That virtual machine serves Cowork, the agentic workspace in Claude Desktop, and Advanced file analysis in Chat. Once every item is in place, the team moves on to delivering the managed settings and the app.